**Q: I created a Salesforce Bulk API 2.0 job and uploaded my CSV, but nothing is processing. What's the full sequence for an ingest job?**

Processing starts only after the upload is marked complete. The salesforce-api skill in Anthropic's claude-tag-plugins repository gives this sequence:

1. Create the job with `POST /jobs/ingest` and the body `{object, operation, externalIdFieldName?, contentType:"CSV", lineEnding}`, where `operation` is `insert`, `update`, `upsert`, `delete` or `hardDelete`.
2. Upload the data with `PUT /jobs/ingest/{jobId}/batches` and `Content-Type: text/csv`.
3. Start processing with `PATCH /jobs/ingest/{jobId}` and `{state:"UploadComplete"}`. Sending `{state:"Aborted"}` cancels the job instead.
4. Poll `GET /jobs/ingest/{jobId}` for the status: `JobComplete`, `Failed` or `InProgress`.
5. Download processed rows as CSV from `GET /jobs/ingest/{jobId}/successfulResults`. The paths `/failedResults` and `/unprocessedrecords` return the other rows.